**Questions and answers on Anthropic's guide "The AI investment firm"**

*When can a process move to the next stage?*
The guide ties that decision to evals, which are tests built from a team's own work. Evals show when a process is ready for the next stage, and the last of the guide's starting steps is to move up "when the evals say so."

*When can a firm hand a process to a new model?*
Evals answer this question too. The guide says they show when a new model can take over.

*In what order does a firm get started?*
There are five steps. A firm picks one process, records the baseline, builds the eval and writes the skill (a written account of how the work is done), connects the systems and names the owners, and then moves up a stage when the evals say so. It picks the next process after that.

*Which controls apply to Claude's work?*
The guide lists five. Access follows existing permissions. Exact calculations run as code. Agents stay out of production paths. A person signs off. Everything is recorded.

*Where do prompts and responses end up?*
They go to the firm's compliance archive. A firm can send them there through its cloud logging or through Anthropic's Compliance API, and the guide notes that the Compliance API comes with Enterprise plans.